Comparing every platform's list of models that accept a reasoning token budget leaves one model in common. Amazon Bedrock and Microsoft Foundry hosted on Azure each contribute a single name, and the same name is marked available on the Claude API, Amazon Bedrock (bedrock-runtime), Claude Platform on AWS, both Google Cloud offerings and Anthropic-hosted Foundry. That model is Claude Haiku 4.5. The comparison covers extended thinking (`budget_tokens` on the Messages API), which is a legacy feature with adaptive thinking as its recommended alternative.